**`shared.passage` and the `source_card` shape**

`shared.passage` is the example key that the ELA mapping of Anthropic's `k12-lesson-plan-creation` skill gives for an anchor text reproduced in `lesson.json`. A reproduced text gets a key of its own, with this shape:

```
{type: "source_card", title, author, excerpt}
```

The key applies only to text that is reproduced. The skill tells Claude not to reproduce a teacher-supplied or copyrighted text. In that case the lesson plan names the text by title, author and where it lives, both in Materials and in the phase that uses it.